**Q: I've inherited an older app that's pinned to Claude Opus 4.1. A coworker told me we can leave it alone and Anthropic will just route us to a newer model. Is that how it works, and if not, what should we move to?**

No, the app has to be changed. According to Anthropic's changelog entry of Aug 5, 2026, Claude Opus 4.1 is retired, and requests to `claude-opus-4-1-20250805` on the Claude API return an error. Any application still calling that model needs a different model ID, meaning the identifier in each request that says which model should answer. Find where your app sets `claude-opus-4-1-20250805` and replace it. For the destination, Anthropic's wording was "we recommend Claude Opus 5."